`builtinBrowserDefaultDomainPolicy` is a Claude Desktop managed configuration key for the built-in browser. In v20.3155.1, released 2026-12-24, the meaning of its `block` value was changed. Under `block`, the policy came to limit two things: which sites Claude opens, and which frames a page loads. At that version it did not limit a page's images, styles and scripts.